The stakeholder-update skill, part of Anthropic's product-management plugin in the GitHub repository anthropics/knowledge-work-plugins, includes a template for updates to cross-functional partners such as design, marketing, sales and support. According to the skill, these partners want to learn what is coming that affects them, what they need to prepare for, and how to give input. The template reads:

```
What's coming:
- [Feature/launch] — [Date]. [What this means for your team].

What we need from you:
- [Specific ask] — [Context]. By [date].

Decisions made:
- [Decision] — [How it affects your team].

Open for input:
- [Topic we'd love feedback on] — [How to provide it].
```